With an AWS access key ID, secret access key, session token, region and workspace ID in environment variables, a developer can check whether an MCP OAuth credential in a Managed Agents vault works. The region appears in both the hostname and the signing string `aws:amz:$AWS_REGION:aws-external-anthropic`. The resulting signed POST, which includes the version and beta headers, is the Claude Platform on AWS form of the beta `mcp_oauth_validate` call:

```bash
curl https://aws-external-anthropic.$AWS_REGION.api.aws/v1/vaults/$VAULT_ID/credentials/$CREDENTIAL_ID/mcp_oauth_validate \
    -X POST \
    -H 'anthropic-version: 2026-10-21' \
    -H 'anthropic-beta: managed-agents-2026-04-01' \
    --aws-sigv4 "aws:amz:$AWS_REGION:aws-external-anthropic" \
    --user "$AWS_ACCESS_KEY_ID:$AWS_SECRET_ACCESS_KEY" \
    -H "x-amz-security-token: $AWS_SESSION_TOKEN" \
    -H "anthropic-workspace-id: $ANTHROPIC_AWS_WORKSPACE_ID"
```